**Rolling out organization-wide instructions for Claude Code**

An administrator who uses MDM, Group Policy, Ansible, or a comparable configuration management tool can push one instruction file to every developer machine running Claude Code. The destination depends on the platform. Windows machines take the file at `C:\Program Files\ClaudeCode\CLAUDE.md`. Linux uses `/etc/claude-code/CLAUDE.md`, and WSL uses that same Linux path. On macOS the file goes to `/Library/Application Support/ClaudeCode/CLAUDE.md`. A file at one of these paths is the managed policy CLAUDE.md, which covers all users on the machine.